A `max_tokens: 0` pre-warm request, used to fill the Claude prompt cache before real traffic arrives, returns immediately once the input is processed. Its response carries `content: []`, `stop_reason: "max_tokens"` and a populated `usage` block. The Claude API bills zero output tokens for the call, but writing the cache is not free: the normal cache-write charge applies to the tokens reported in `cache_creation_input_tokens`.